**What URL do I hit to update a workspace on the Anthropic-managed Google Cloud setup? I'm new to it and can't work out where the project goes.**

For Google Cloud (Anthropic managed), the Update Workspace POST goes to:

```
https://claude.googleapis.com/v1/projects/$ANTHROPIC_GOOGLE_CLOUD_PROJECT/locations/global/claudeOrganization/invoke/v1/organizations/workspaces/$WORKSPACE_ID
```

Read it in two halves. The first half is specific to Google Cloud: the host `claude.googleapis.com`, then `/v1/projects/` with your project, the location `global`, and `claudeOrganization/invoke`. The second half is the ordinary Claude API path, `/v1/organizations/workspaces/{workspace_id}`, the same one used at `api.anthropic.com`. That layout is why `/v1/` appears twice in the URL. Fill `$ANTHROPIC_GOOGLE_CLOUD_PROJECT` with the Google Cloud project and `$WORKSPACE_ID` with the Workspace being updated.